One question to CAIS's assistant CAISey covers all of a household's alternative positions. It requests IRR, TVPI, DPI and RVPI, net or gross; lockup and redemption terms; upcoming capital calls; capital calls, contributions, distributions, subscriptions and redemptions since the window opened; dated commitment, called to date, unfunded commitment and NAV; and each position's account, fund, share class, manager, strategy and type (drawdown, or evergreen or interval). Gaps are pursued with "For the same positions, please give {missing}.", where `{missing}` lists the unstated fields, followed by a request to name the household. This is the alternatives brief template in `ask-caisey.md`, in the Claude for Financial Advisors plugin.